**Calling List Models with curl**

List Models (`GET /v1/models`, in the beta Claude API reference) returns the models available for use in the API, with more recently released ones first. A curl request goes to `https://api.anthropic.com/v1/models` with two headers: `anthropic-version` set to `2026-10-21`, and `Authorization` carrying the API key as a bearer token, read here from the `ANTHROPIC_API_KEY` environment variable.

```bash
curl https://api.anthropic.com/v1/models \
    -H 'anthropic-version: 2026-10-21' \
    -H "Authorization: Bearer $ANTHROPIC_API_KEY"
```